A cache write in Claude prompt caching happens only at a breakpoint, which is a block marked with `cache_control`. Each marked block produces exactly one cache entry, and that entry is a hash of the prompt prefix ending at the block. Earlier positions get nothing. If block 10 holds a request's only breakpoint, that request stores an entry for block 10 and none for blocks 1 through 9.